A front-end contractor maintains a web application whose content changes as people use it and in which some elements stay hidden. He doubts that an agent which only clicks on screen positions could handle it. The README of Anthropic's browser-use-demo quickstart lists two advantages over coordinate-based automation, beyond reliability, that bear on his doubt. The first is direct DOM manipulation, where the DOM is the page's element structure. According to the README, this provides structured visibility into page elements and their properties, which enables precise interactions with dynamic content, hidden elements and complex web applications. The second is web-specific actions: the demo's browser tool has built-in support for navigation, text extraction and form completion. He can examine the JavaScript utilities for DOM extraction, element finding and form manipulation in `browser_use_demo/browser_tool_utils/`.